# Helm and Docker Compose compared: taking the old tunnel certificate out of service

An MCP tunnel in Claude Enterprise that uses a server certificate you supplied needs one more step after a certificate from the new certificate authority (CA) is deployed. That step ensures that nothing serves the old certificate any longer. The goal is identical on both platforms, but the evidence differs.

| | Helm | Docker Compose |
| --- | --- | --- |
| Unit of work | Each cluster | Each host |
| What you do | Restart the deployment | Confirm a reload, or create the containers again |
| When it's done | The rollout has ended and no old pod is listed | Every host meets one of two conditions |

**Helm.** Trigger the restart, then list the gateway pods. The commands assume the name `mcp-tunnel`.

```bash
kubectl -n mcp-tunnel rollout restart deployment/mcp-tunnel
kubectl -n mcp-tunnel get pods -l app.kubernetes.io/component=gateway
```

Issuing the restart isn't enough. Wait for the rollout to end and for the second command to show no old pod. Installs made with `kubectl apply` or Kustomize follow these Helm steps as well.

**Docker Compose.** A host passes in either of these ways:

1. From the deployment directory, `docker compose logs --since 1h mcp-proxy` shows `TLS certificate reloaded`, stamped with a time after you copied the new files.
2. You created the host's containers again after that copy.

Timing matters in both cases, and the copy is the reference point. Hosts may pass by different conditions, but a single host that meets neither means you don't continue.

On either platform, the tool-call test of the tunnel runs when each install serves the new certificate.